**Q: So once I've published a document from Claude with grtwo-docs, I can still go back and fix a typo or take it down later, right? I'd hate for it to be a one-way thing.**

Yes, that's correct. The grtwo-docs plugin for Claude handles more than publishing. You can update a document's title and its body text, which covers fixing a typo, and you can delete documents you no longer need. To find what you've already published, the plugin can list your documents and retrieve a document's content by its slug, the identifier used to look that document up. These actions are available directly from Claude, and the plugin's tools include `list_documents`, `get_document`, `update_document` and `delete_document`.